**Briefing: How RileyBot Uses Claude**

**What it is.** RileyBot is a Claude-powered learning assistant for K-12 (school-age) students, built on the Claude Platform. Anthropic's case study classifies it as a small European company in the education industry. It is meant to make students' learning more effective while teachers and parents keep complete transparency into how children interact with AI.

**What it knows about a student.** RileyBot integrates with school management systems, and through them it understands four things about each student: age, classes, teachers and learning needs.

**What that allows.** According to the case study, the integration lets Claude in RileyBot do the following:

- It provides age-appropriate responses and accommodates learning needs.
- It offers instructions that guide students toward the answer instead of simply handing it over.
- It gives feedback on student work submitted through photo uploads.
- It supports voice conversations for natural interaction.
- It flags inappropriate content for teacher review.
- It gives parents visibility into their children's AI interactions.

The last two functions serve the adults around the student: flagged content goes to teachers, and parents can see what their children do with the AI.

**Reported results.** The case study credits RileyBot with Claude with five outcomes. Students gain self-efficacy, meaning belief in their own ability to succeed, along with confidence in learning. Classroom disruption falls because students get unstuck quickly. Responses are age-appropriate and based on student learning needs. AI interactions are fully transparent to teachers and parents. Strict safety standards for K-12 students are maintained.